**I'm new to embedding Zoom in a web app. Am I supposed to decide up front whether it runs on WebRTC or WebAssembly?**

No, the SDK makes that decision. According to the HD video resolution guide in the Zoom plugin for Claude, version 2 of Zoom's web SDK selects the mode automatically, based on network conditions and device conditions. The two candidates are WebRTC, which is the primary mode, and WebAssembly, which is the fallback that uses a custom Zoom codec. Because the selection depends on the network and the device, the mode in use is not a fixed property of your app.